**Absent, invalid, wrong-type or wrong-tunnel credentials**

Credential problems surface in several ways during MCP tunnel setup for Claude Enterprise. The log may say `it has no credential`. A setup token that has stopped being valid, or a Developer API key or connect token stored in its place, produces a 401, though a forward proxy that drops `anthropic-beta` must be excluded first. Another tunnel's setup token produces 404 `Tunnel not found` even though your ID agrees with the tunnel's page. Each of these is cured by a setup run with a new token.